While reviewing configuration for a podcast-transcript search tool, a developer notices that a teammate's access rule never says whom the identity token must be addressed to. He worries that a token issued for any service will now be accepted.

It won't. The tool uses Workload Identity Federation with Idira Secure Workload Access (SWA), where a federation rule checks each JWT-SVID (SWA's short-lived identity JWT) presented for exchange. When `audience` is left out of the rule, the check for `https://api.anthropic.com` still happens. This `match` block therefore requires the Anthropic audience:

```json
"match": {
  "subject_prefix": "spiffe://prod.example.com/k8s-nodegroup/ns/my-namespace/sa/my-service-account"
}
```

Omitting the field also doesn't excuse the workload from requesting that audience. With spiffe-helper, `helper.conf` sets `jwt_audience = "https://api.anthropic.com"`. The audience can be written explicitly in the rule by adding `"audience": "https://api.anthropic.com"` to `match`.